While reviewing a fitness-class scheduling assistant, an engineer sees that its Claude API access rule names the workload and nothing else. The same workload also asks SPIRE for tokens addressed to an internal booking database, and she wonders whether those would be accepted too.

They would. In Workload Identity Federation, a federation rule with no `audience` matcher accepts JWT-SVIDs (signed SPIFFE identity tokens) issued for any audience, including those the workload requested for unrelated relying parties. Always set `audience` on the rule:

```json
{
  "match": {
    "subject_prefix": "spiffe://prod.example.com/ns/studio/sa/scheduler",
    "audience": "https://api.anthropic.com"
  }
}
```

The same value must be requested when the token is fetched, either in spiffe-helper's configuration or in the Workload API call. In Python with py-spiffe:

```python
from spiffe import JwtSource

jwt_source = JwtSource()
svid = jwt_source.fetch_svid(audience={"https://api.anthropic.com"})
```

Anthropic then rejects SVIDs that were issued for other relying parties.